**Reply to a reader: "Mythos 5.2 and Fable 5.2 cost the same, so can I pick either?"**

*The letter.* "My batch job regrades programming exercises overnight and uses about 30 million input tokens and 4 million output tokens. We run Claude Opus 5 today. I noticed that Claude Mythos 5.2 and Claude Fable 5.2 share a price. Are both open to us?"

*The answer.* The prices match, but access differs. In the Message Batches API, which processes Messages requests asynchronously, each of those models costs $4 / MTok for input and $20 / MTok for output, where MTok is a million tokens. Mythos 5.2 has limited availability, as do Claude Mythos 5.1 and Claude Mythos 5. Only organizations verified through one of Anthropic's verification programs can use them. The Cyber Verification Program is one example, and you request access by applying to whichever program covers your use case. Fable 5.2 carries no such label in the batch price list.

Here is your workload at batch rates:

| Models | Input / output per MTok | Job cost |
| --- | --- | --- |
| Claude Opus 5.6, 5.5 | $2 / $10 | $100 |
| Claude Opus 5, 4.8, 4.7, 4.6, 4.5 | $2.50 / $12.50 | $125 |
| Claude Fable 5.2, Mythos 5.2 | $4 / $20 | $200 |
| Claude Fable 5.1, Fable 5, Mythos 5.1, Mythos 5 | $5 / $25 | $250 |

You pay $125 per run now. At equal token counts, Opus 5.6 or Opus 5.5 would lower that by $25, and Fable 5.2 would cost exactly double Opus 5.6. The figures compare price alone, so try your exercises on any candidate before switching.